An IT manager at an architecture practice, Greg, comes back from leave and hears that the company's Claude Code content is now being kept, when it previously was not. Nobody in the office remembers making the switch, and he wants a dated record instead of hallway recollections.

The Claude API's compliance activities feed logs exactly this event. The activity `org_claude_code_zero_data_retention_disabled` (object `OrgClaudeCodeZeroDataRetentionDisabled`) means that a primary owner disabled zero data retention for Claude Code. From then on, Claude Code content is retained according to the organization's data retention settings. Greg can filter for it:

```
GET /v1/compliance/activities?activity_types[]=org_claude_code_zero_data_retention_disabled
```

The `actor` field identifies who acted, and the optional `created_at` field carries the time. A page can be short while `has_more` is `true`, so he should keep paging until it is `false`.